Marcus, a finance analyst, has a quarterly report, a page of rough notes, and a long chat with Claude about the numbers. The board meets Friday, and he has been pasting paragraphs into a blank PowerPoint file one at a time.

Claude Slides fits this job. It is the tool for presentations, and it makes on-brand decks from notes, reports, or an existing conversation, so any of Marcus's three materials can serve as the starting point. When the deck is ready, he exports it to PowerPoint or PDF.

If Marcus can't find the tool in his Team or Enterprise organization, his admin should look in Organization settings > Artifacts. Claude Slides has its own setting there, separate from the settings for Claude Design, which handles designs, prototypes, and interactive microsites.